Reviewing a pull request for a Windows remote-inspection tool, a senior engineer saw that the code entered the video call first and attached its callbacks afterward. He wanted a reference for the right order of startup steps.

The Video SDK Windows preflight runbook in the Zoom plugin for Claude (anthropics/knowledge-work-plugins) gives the lifecycle order for a Zoom Video SDK session:

1. Initialize the SDK client/context and register event listeners.
2. Generate or fetch the session token from the backend.
3. Join the session and establish media streams.
4. Handle participant, media and control events during the active session.

Listener registration sits in step one, before the token and before the join, so the pull request has it out of order. The runbook's decision tree names a listener binding or ordering issue as one likely cause of stuck media state.